A code review of an Amazon Bedrock integration should include one extra step if the model is Claude Opus 5.6 or Claude Sonnet 5.6: list each Claude feature the code depends on and see whether the serving endpoint lacks it. The procedure matches the one for Claude Mythos 5.2 and Claude Fable 5.2. Until Mantle appears for the 5.6 models in Anthropic's docs, the only endpoint to review against is `bedrock-runtime`, whose page lists its missing features.